Working inside a throwaway container, Yusuf wants to begin carefully and drop the prompts later, once he trusts the direction of the work. He presses `Shift+Tab` repeatedly, but the no-prompts option isn't offered.

In the Claude Code CLI, `bypassPermissions` runs everything without asking, with a few exceptions, and is meant for isolated containers and VMs only. It joins the `Shift+Tab` cycle only after a session starts with one of these:

- `--permission-mode bypassPermissions`
- `--dangerously-skip-permissions`
- `--allow-dangerously-skip-permissions`
- `permissions.defaultMode: "bypassPermissions"` in user, `--settings`, or managed settings

The `--allow-` variant fits Yusuf's plan, because it adds the mode to the cycle without activating it:

```bash
claude --allow-dangerously-skip-permissions
```

He can then cycle to it when ready, and the status bar shows `⏵⏵ bypass permissions on`.